Automation built on the `ant` CLI needs a way to tell that a Claude API call went wrong and a place to read why. The explanation lands entirely on stderr: the request's method, its URL and the response status, followed by the body of the response. A script that wants those details therefore reads stderr. To branch on failure itself, the script tests whether the command exited with code 1.